To have the Claude API summarize a conversation's older turns at a moment the application picks, a request needs two things: a beta header and a parameter. The header value is `compact-2026-09-04`. The parameter is named `compaction` and sits at the top level. Together they belong to compaction on demand, which is in beta.